At a retail company, Tomás has relied on a simple trick to decide who gets which Claude tools: he picks each person's seat tier, Standard or Premium. He wants certain staff to remain without Claude Code after the company's Claude Enterprise seats change.

The trick stops working after the seat migration. With single-SKU consumption, in which one Claude Enterprise seat replaces Standard and Premium, seat tiers no longer control which tools users can access. Admins manage access through role-based access controls (RBAC) instead.

Timing matters here. Anthropic recommends that an organization needing to restrict specific users' access to tools like Claude Code or Cowork configure its RBAC policies before migrating. Tomás should therefore set up those policies while the old seat types still exist, so the restrictions are in place when the seats convert.